Priya runs IT governance at a logistics firm. Last week an organization-wide Claude option flipped, and her current method of finding out what changed is comparing screenshots of the admin screens taken a month apart.

The Claude Compliance API replaces the screenshots. Calling `GET /v1/compliance/activities` lists activities for her tenant, and a `ClaudeOrganizationSettingsUpdated` activity carries an `updates` array with one object per changed setting. Each object's `type` names the setting, `previous_value` holds the value right before the change, and `current_value` holds the value right after it. Both values are optional and can be null, so her script should not assume they are present.

The activity itself may also include `id`, `attestations`, `created_at`, `organization_id` and `organization_uuid`, all optional, which tell her when the change happened and in which organization.